The manifest of Claude for Microsoft 365 in Claude for Government, `manifest-fedstart.xml`, is a small XML file that tells Office where to load the add-in from. When deploying it in the Microsoft 365 admin center, the administrator should upload the saved file rather than enter its web address. Uploading means that Microsoft's service doesn't have to reach the agency's Claude for Government host. The advice is the same on the **Add-ins** page and on **Integrated apps**. The add-in is in early access in Claude for Government.